Members and their access, seats, seat tiers with their names, usage, limits, credits, and **Readiness** steps are all data that Claude can look up for the organization currently open in the Claude for Government admin portal. The lookup happens in the Ask Claude panel, for any administrator, when a question needs it. One exception applies: usage and credit reports are withheld while the **Organization Analytics connector** setting is off and locked at the tenant level.